# What the Code Modernization plugin sets out to deliver

Code Modernization (`code-modernization`) is a plugin for Claude Code, distributed in Anthropic's `claude-plugins-official` marketplace. Given a legacy codebase, it produces four results: an account of what the code is and what it does, a plan that the user approves, the modernized code itself, and proof that the new code behaves like the old. Its README says that it handles any language and any kind of move, whether that is a newer version of the same technology, a rewrite in a different one, or a rebuild on a new architecture.

The README gives a reason for the fourth result: "Modernization fails quietly: the new code passes the tests someone wrote, and differs on the inputs nobody thought of." The plugin therefore rests its proof on evidence that a script can check, and not on the model's opinion. The command `modernize-verify <name>` runs after a build, ideally in a fresh session, and repeats the work rather than relying on the notes that the build left.

Verification ends with one verdict for each module, which the script `scripts/proof_pack.py` computes:

- **PROVEN**
- **PARTLY PROVEN**, which comes with a statement of what is missing
- **NOT PROVEN**, given when nothing ran, something differs, or a test fails

The environment can cap the verdict. A mainframe program, or a system that runs only in production, may be impossible to execute where the user works. In that case old behavior can be checked only against recorded outputs, and PARTLY PROVEN is the highest verdict available.